Async tools on the Claude API are slow tool calls that get answered right away with `status: "running"`. The Claude SDK tool runner, the beta helper that automates the tool-calling loop, doesn't support them. The runner is otherwise the default for custom-tool agents on the Messages API, so async tools are an exception: an agent that uses them needs a loop that you write yourself.